# Troubleshooting `blockReadsOutsideWorkingDirectories` in Claude Code

These entries apply when `permissions.blockReadsOutsideWorkingDirectories` is on. The setting requires Claude Code v2.1.257 or later and makes Claude's file tools refuse reads outside the working directories.

**I set it to `false`, and reads are still refused.**
A `false` means the same as unset, while a `true` in any settings file applies. Delete the key from every settings file that sets it, and restart each running session afterward.

**A folder listed in `additionalDirectories` is refused.**
Check which file lists it. The block ignores directories added only in repository settings. That covers `.claude/settings.json`, and it covers `.claude/settings.local.json` too unless git reports that file as untracked. When git tracks the local file, or the folder is not a git repository, the local file counts as repository settings. Move the entry to your user settings. Entries in managed settings also count, as do directories added through `--add-dir` or `/add-dir`.

**A Bash command prompts me in `bypassPermissions` mode, though it only names project paths.**
The shell parser probably could not trace it. Running a subshell or changing directory more than once are two examples of what causes this. Under the block, an untraceable command prompts you even in `bypassPermissions` mode and even if its paths are all inside the working directories. You won't see this prompt when the command runs in the sandbox and the sandbox enforces the block.

**I expected a prompt for a shell command and did not get one.**
Besides the sandbox case, consider your mode. In auto mode or plan mode, on a direct connection to the Anthropic API, the auto mode classifier can review shell commands that would otherwise prompt you.